**`/logout` and `claude update` for a missing account option**

The `/logout` command and `claude update` form the start of the fix when Claude Code doesn't offer to authenticate with a preferred Pro, Max, or Ultra account. The full sequence has four steps. First, log out of the active session completely with `/logout`. Second, update Claude Code:

```
claude update
```

Third, restart the terminal completely so the change takes effect. Fourth, start Claude Code again and select the correct account:

```
claude
```